Marco's repository has a `secrets` folder that his local Claude Code settings block from being read. He wants the same block when the code is scanned in CI.

The Claude Security GitHub Action loads none of the repository's Claude Code settings, so a deny rule stored there has no effect on a scan. To keep the rule, Marco must pass it in `claude_args`, the input that adds arguments for Claude Code after the action's own:

```yaml
        with:
          claude_args: --disallowedTools "Read(./secrets/**)"
```

This protection is partial. A `Read` rule does not stop every shell command, so the folder's contents are not fully out of the scan's reach. For that reason secrets should be kept out of the repository altogether, and Marco should move them even after adding the rule.